A precise date, a person's name, or a quotation is a warning sign in finished work if no input to the task accounts for it. The way to confirm facts and figures is to go back to the material behind them: have Claude say which documents it drew on, then review those documents yourself. This is how to verify accuracy when reviewing a deliverable from Claude Cowork.